**Resumable Messages: set a limit for the turn**

Resumable Messages, a beta feature of the Claude API, let a single assistant turn pause and continue in a later request by means of a resumption token. A turn isn't restricted to one pause and can pause many times. For that reason, the client should define its own limit for the turn and stop sending the token back once that limit is reached. The API bills each request that it serves, retries included.